**Q: I keep pressing Tab in my Claude Slides deck, expecting to land on each shape, but it skips over the whole slide. Is this a bug?**

It's by design. In the Claude Slides editor, the slide counts as a single Tab stop, and its objects sit inside it. Tab to the slide, then press Return (Enter on Windows) to go in. From there, Tab and Shift+Tab move between the slide's objects, and Tab won't carry you off the slide. Home selects the first object and End the last.

Groups nest the same way: press Return on a group to reach the objects inside it. To get out, Escape takes you back to the slide, while Shift+Return (Shift+Enter on Windows) goes up one level from inside a group.